# How to connect a Claude Agent SDK workshop tool to an authenticated API

These steps convert the Python `search_knowledge_base` tool in the Claude Agent SDK workshop (anthropics/agent-sdk-workshop) from its mock, which loaded `knowledge_base.json` and matched article titles, to a real search endpoint.

**1. Store the key.** Add it to the `.env` file beside your Anthropic key:

```
ANTHROPIC_API_KEY=sk-ant-...
KB_API_KEY=your-kb-key
```

No extra loading code is needed, because `agent_base.py` calls `load_dotenv()`, which picks up everything in `.env`.

**2. Leave the definition alone.** The `@tool` decorator receives the name, the description and the schema `{"query": str}`. The async function below it accepts a dict, reads its input with `args.get("query", "")` and returns a dict through the workshop helper `_text_result`.

**3. Rewrite the body** so that it calls the service and catches HTTP failures:

```python
import os
import httpx

@tool(
    "search_knowledge_base",
    "Search the internal knowledge base for articles matching a query.",
    {"query": str},
)
async def search_knowledge_base(args: dict) -> dict:
    query = args.get("query", "")
    async with httpx.AsyncClient() as client:
        try:
            resp = await client.get(
                "https://your-kb.example.com/api/search",
                params={"q": query},
                headers={"Authorization": f"Bearer {os.environ['KB_API_KEY']}"},
            )
            resp.raise_for_status()
        except httpx.HTTPError as e:
            return _text_result(f"Search failed: {e}. Try a different query.")
        results = resp.json()
    return _text_result(format_results(results))
```

Replace the example URL with your own endpoint. `format_results` stands for the function that turns the parsed JSON into text. The bearer token is read through `os.environ`, so the key itself never appears in the tool code. When the request fails, the `except httpx.HTTPError` branch returns the failure as a readable message that suggests a different query.